Cost tracking and allocation ranks among the common uses of the Claude Code Analytics API. Organizations monitor Claude Code spending patterns with it and allocate costs by team or project. Each record's `model_breakdown` lists token counts and `estimated_cost.amount` per Claude model, an estimate in cents USD. One actor can have several records for the same day, so add them together to get that actor's daily total.